# How PreModelSwitch hooks stop a model change in Claude Code

A PreModelSwitch hook gets to rule on a requested model change in Claude Code before the change takes effect. It can deny the switch or answer `ask` to request confirmation. If the switch isn't approved, the session continues on its current model and Claude Code reports the block:

```text
Model switch to Opus 4.6 was blocked by a PreModelSwitch hook: Opus 4.6 is retired for this project. Use a newer model.
```

The target model is named when you typed the command. A switch requested by an Agent SDK host or through Remote Control produces the shorter `Model switch blocked by a PreModelSwitch hook`, with no model name.

In the example, the sentence after the colon was written by the hook, which supplies such a reason when it denies a switch or asks for confirmation. The response is to do what the reason asks or choose a model your hooks allow.

Claude Code writes the reason itself in other cases. Three of them concern the hook's answer:

- **Too slow.** `PreModelSwitch hook <name> did not respond before its timeout` means the hook missed its deadline, which blocks the switch. Repair the hanging command or raise that hook's `timeout`, and try again.
- **Nobody to ask.** `confirmation required, and this session cannot ask` means the hook answered `ask` without a reason and a control request cannot display the prompt. A `/model` command in a `-p` run adds `(run /model interactively to confirm)` after the reason. Switch from an interactive session, or change the hook's decision for that model.
- **No verdict.** `a PreModelSwitch hook failed before answering` and `PreModelSwitch hooks were cancelled (the control stream closed) before answering` both mean the run ended undecided, which Claude Code doesn't count as approval. Run `claude --debug` to find the failure, then repeat the switch.